One clear recommendation, rather than a dump of Zoom's product catalog, is what Claude is told to prefer when a user brings an integration idea to the partner-built Zoom plugin. Clarifying questions are limited as well: Claude should ask a short one only if the route to the right skill is genuinely ambiguous. Both instructions are operating rules, numbered 1 and 2, of the plugin's `start` skill in anthropics/knowledge-work-plugins.